**Q: I assumed user profiles in the Claude API were tucked away under a beta namespace in the TypeScript SDK. Where do the methods live, and how do I attach a profile to a message?**

User profiles are in the non-beta namespace of `@anthropic-ai/sdk`, so you reach them directly on the client as `client.userProfiles`. Three calls manage them:

- `client.userProfiles.create(...)` creates a profile.
- `client.userProfiles.retrieve(id)` fetches one by its id.
- `client.userProfiles.list()` lists them.

To use a profile in a request, take the profile id that was returned and pass it as `user_profile_id` on `client.messages.create`:

```typescript
const response = await client.messages.create({
  model: "claude-opus-5-6",
  max_tokens: 16000,
  user_profile_id: profileId, // the returned profile id
  messages: [{ role: "user", content: "What is the capital of France?" }],
});
```

The request field is snake_case, while the client namespace is camelCase.